**When each step happens: a timeline for Claude Managed Agents in a PHP product**

Work on Claude Managed Agents (reached in the PHP SDK through `$client->beta`) falls at three different moments, and each operation has its proper one.

**While editing the repository.** Agent and environment definitions are written as files under version control. The agent definition is the home of `model`, `system` and `tools`.

**At setup.** The CLI command `ant apply` syncs those files. Anthropic recommends this arrangement: creating and updating, called the control plane, is the CLI's job. A product that has to provision programmatically can call `$client->beta->agents->create` and `$client->beta->environments->create` from PHP. Such calls run at this same moment, in setup code, and stay out of production request handling. Whichever route is taken, this stage must finish first, because no session can start until its agent exists.

**On each request.** PHP code handles the data plane, meaning that it starts sessions with the agent ID stored during setup.

```php
$session = $client->beta->sessions->create(
    agent: $agentId,
    environmentID: $environmentId,
    asyncTools: ['type' => 'enabled'],
    title: 'Report request',
);
```

A request sometimes needs a different model, system prompt or tool list from what the agent defines. That need does not move agent creation into the request. Passing the `agent_with_overrides` form of `agent` changes those settings for the one session being started and for no other. A change intended for all future sessions goes back to the first stage: edit the definition file and sync it with `ant apply`.